A territory manager for an industrial cleaning company is expanding into a new city. She needs facilities directors at manufacturers there, suspects some are already in her team's records, and wants to see what new contacts would cost before she brings them in.

The Enginy plugin for Claude has a skill named `build-targeted-lead-list`. Enginy's marketplace listing says it finds prospects by role, industry, location or buying signal. Her search uses three of those: facilities director as the role, manufacturing as the industry and the new city as the location.

The skill offers two routes. It can search existing records, which would surface matching people her team already has. It can also preview matches from Enginy's AI Finder, along with estimated credits, before importing a list. On the second route she sees both the matches and the credit estimate ahead of the import.